A data team's agent kicks off a long export through a custom tool. Several minutes in, the client's event loop ends without an exception, the program treats that as completion, and the report is never collected.

A quiet end of the stream does not mean the work is done. In Claude Managed Agents, a session stream can drop, and the server can also close it with no error after several minutes in which no event occurred, which one long call can cause. A client for a session with async tools, where the agent keeps working while calls run, should therefore reconnect until the turn is over. After each reconnect it reads the session's event history to pick up what it missed. The signal to stop is an idle other than `requires_action`. Recording event IDs before starting calls keeps the export from running twice when history is reread.